**Q: Can a subagent spawn subagents of its own in the Claude orchestration mode example? And should I catch an exception for when one runs too long?**

No to both. In the Python example for the Claude API, `run_subagent(model: str, prompt: str) -> str` handles one workflow subtask as a small nested agent loop. Its requests pass `tools=[BASH_TOOL, REPORT_TOOL]`: the bash tool and `report_findings`, the tool that files its results. The `Workflow` tool that triggers fan-out isn't offered.

The loop makes at most `MAX_SUBAGENT_TURNS` requests. Exhausting them raises nothing, and the function returns a plain string:

```python
for _ in range(MAX_SUBAGENT_TURNS):
    ...
return "(subagent hit the turn limit before finishing)"
```

To detect that case, check the return value. Note that the example's bash handler has no sandbox, so commands run with the permissions of the launching process.